**My desktop driver sends Claude downscaled screenshots. Which values need converting, and which way?**

Conversion runs both ways whenever screenshot size and display size differ, and with the beta computer toolset in the Claude Python and TypeScript SDKs your driver performs it.

- **Incoming points:** turn each `coordinate` and `start_coordinate` from screenshot pixels into display pixels before acting.
- **Outgoing position:** turn the location that `cursor_position` reports from display pixels into screenshot pixels.
- **Zoom:** scale the `region` of a `zoom` call by the same factor as the other incoming points.

One case needs no arithmetic. A click or scroll that arrives without a `coordinate` happens at the cursor, so there is no point to translate. The SDK passes Claude's points through unchanged, so put this logic in your `BetaAbstractComputerToolset20260801` subclass.